**Getting files and repositories into a self-hosted sandbox**

If an agent needs input files or a GitHub repository and its tools run on your own machines, you put those materials in place yourself: you stage the files and you mount the repository. The reason is that moving Claude Managed Agents (beta) to a self-hosted sandbox means giving up two session resources that Anthropic-managed cloud environments provide, namely `file` and `github_repository`.